**Must a team use Python to answer slow Claude tool calls later?**

Your backend language is unlikely to be the obstacle. Replying to a minutes-long tool call at once and delivering its outcome afterward takes a way to flag a `tool_result` as unfinished and a tool that Claude can call to pause. Those are the `status` field and the wait tool, and together they make up async tools on the Messages API. Rust, Ruby, PHP, Java, Go, C# and TypeScript all offer both, as Python does, each in its own spelling. No beta header is needed for the feature itself.